An engineering manager maintains a decades-old benefits system whose rules were never fully written down. He wants to move it to a newer language but does not want to give up control over what gets changed.

Anthropic presents Claude Code for this job, including backlogs of legacy COBOL. In Anthropic's description, Claude Code reads the legacy system, documents logic that was never recorded, writes tests, and moves modules to modern languages. The agency's engineers keep two responsibilities: they set the architecture, and they sign off on every merge.

Anthropic says this use is best for agencies running decades-old benefit, tax, and case systems, and it claims that agencies can update a COBOL backlog years ahead of plan.